**ZDR status of message threads**

Zero data retention (ZDR) eligibility doesn't extend to message threads, the beta Claude Messages API feature turned on with `thread`. Other ZDR eligible features are unaffected by using it. While a thread exists, the API keeps it in memory, encrypted under a server-managed key, and it is never written to durable storage. Deletion happens no more than 1 hour after the thread was last used.